The `description` field of a `PluginVersion` object, returned by Create Plugin Version in the Claude Plugins API, is the plugin manifest's description, or null when it declares none. It can exceed 500 characters, the limit on `description` in an uploaded manifest. A description the manifest takes from a `SKILL.md` is cut to its first 500 characters, so when the manifest's text equals the first 500 characters of exactly one distinct skill `description` in `components`, that skill description is returned instead. The API serves Claude Enterprise organizations only, excluding Claude Console and HIPAA-readiness organizations.